**Q: I keep typing things like "in the third paragraph under the second heading, change the bit about pricing." Is there a faster way to point Cowork at the text I mean?**

There is, when the draft is a Markdown document. Claude Cowork lets you edit drafts in place:

1. Highlight the text you want changed in the Markdown document Claude drafted.
2. Click "Edit with Claude."
3. Type your request.

Claude makes the edit right where you marked it. Since the highlight identifies the location, you don't have to describe the section in your task thread. For your example, highlight the pricing sentences, click "Edit with Claude," and type the change you want.